Marketing at a regional insurer has taken to an AI agent, and now finance and operations are asking for it too. The IT director hesitates, unsure who should get it, how to keep bills in check, and how to know what people do with it.

Those are the questions Anthropic said early enterprise adopters of Claude Cowork ran into. On April 9, 2026, the company wrote that once adopters saw Claude Cowork take hold in one team, they often wanted to roll it out more broadly. That raised questions of who gets access, spend management, and how to see what is happening across teams. Anthropic's stated view was that deploying agents with Claude Cowork's capabilities across an organization requires governance and visibility for admin teams, and it announced additional admin controls that day.